Non-standard schema keywords, meaning those that are not part of JSON Schema, cause a 400 on Claude Opus 5.6 and Claude Sonnet 5.6 when they appear in a schema for structured outputs (JSON outputs or strict tool use on the Claude API). OpenAPI's `nullable` and a custom `x-order` are examples. They don't have to be typed by hand: Pydantic's `json_schema_extra`, Zod's `.meta()` and an MCP server's schema can each introduce them. The SDKs leave such keywords in strict tools and raw schemas.